An observability engineer charts hook activity from Claude Code and wants to keep sessions launched with `--safe-mode` apart from everyday ones. He has been asking teammates to message him whenever they use the flag.

Claude Code's OpenTelemetry export records it already. The events `claude_code.hook_registered`, `claude_code.hook_execution_start`, and `claude_code.hook_execution_complete` each carry a `safe_mode` attribute. Its value is the string `"true"` when the session was started with `--safe-mode` and `"false"` otherwise. He can filter on `safe_mode` equal to `"false"` for the normal chart and build a second view from the `"true"` events. The attribute requires Claude Code v2.1.169 or later, so his filter can be relied on only for machines running at least that version; events from older installs need separate handling.